**Version pinning for path references in `ant apply`**

Pinning is what `ant apply` (the `ant` CLI command, version 1.30.0 or later, that syncs Claude API resources from files) does with a relative path to an agent or skill. The reference is set to the version just applied, so one run that updates `reviewer.md` or a skill also updates each resource that points at it. Paths are accepted inside objects too, and the neighboring keys survive. In this deployment frontmatter, `access` is kept:

```yaml
agent: ../agents/reviewer.md
resources:
  - path: ../memory_stores/review-notes.yaml
    access: read_write
```